**`ooxml/scripts/validate.py` and when it runs**

`ooxml/scripts/validate.py` is the validator script in an example document editing Agent Skill for Claude Platform. The Skill has Claude run it straight after changing `word/document.xml`, in a step marked "Validate immediately":

```bash
python ooxml/scripts/validate.py unpacked_dir/
```

If validation fails, Claude is instructed to review the error message carefully, correct the problems in the XML, and run the same command again. Repeating the check in this way catches errors early.